# Layering Claude Desktop's policy under a Claude Code policy

Code in Claude Desktop on third-party (3P) runs the Claude Code engine, and Claude Desktop supplies some of its restrictions, such as the sandbox's folder and network limits, as managed policy. When a device also has Claude Code's own managed settings, Claude Code treats those as the administrator policy and by default ignores the values from Claude Desktop.

One key in the deployed Claude Code managed settings changes that outcome:

```json
{
  "parentSettingsBehavior": "merge"
}
```

With this content in `managed-settings.json`, Claude Desktop's policy values sit in a layer beneath the Claude Code policy, so both apply. The key needs Claude Code v2.1.133 or later, and Claude Desktop on 3P includes such a version. A `policyHelper` is an exception, because Claude Code never merges its output with Claude Desktop's values.

Merging has a side effect on MCP servers. If `managedMcpServers` lists a server, or if `allowedPluginMcpServers` is set, Code sessions under `"merge"` stop loading the MCP servers that users add to Claude Code.

Two keys in the Claude Code policy also weaken `blockReadsOutsideWorkingDirectories`, the Claude Desktop key that limits reads, once the policies are merged:

* `sandbox.filesystem.allowManagedReadPathsOnly` narrows the block to Claude's file tools. A shell command that Claude Code recognizes as reading outside the working directories then needs approval, where it would otherwise fail.
* `allowManagedPermissionRulesOnly` takes away the session's read access to its plugin and attachment folders, which breaks skills that read their own files.

An administrator who relies on the read block omits both keys from the Claude Code policy.